# Comparison: three kinds of ci-review run

The ci-review skill is the scan that the Claude Security plugin's GitHub Action performs, unattended, in the job. A pull request leads it to scan the changes; any other event, for example a schedule or a manual run, leads it to scan the checked-out branch. A third kind of run does no scanning at all. Fields in the probe file `.git/claude-security-probe.json` select among them.

| | Change scan | Branch scan | Fixes-only run |
|---|---|---|---|
| Probe setting | neither flag is `true` | `branch_scan` is `true` | `fixes_only` is `true`, `branch_scan` is not |
| Recipe for scanning | scan-changes | scan-codebase | none |
| Coverage | the pull request's changes | the whole repository, unscoped | an existing report |
| Writes `CLAUDE-SECURITY-COMPLETE` | if a report was rendered | after the redactor, if a report was rendered | no |

A branch scan sets the recipe's `focus` by the recipe's size gauge and goes straight from the scan to the completion mark and a short report. That report states what was scanned, how many findings there were, and the stamped verification status, and it offers nothing further.

A fixes-only run depends on the completion mark that an earlier scan left. The file `CLAUDE-SECURITY-COMPLETE`, which holds the word `complete`, identifies the report directory to work on inside the probe's `reports` folder. The skill performs the suggest-patches step there and then gives its final report, leaving out the scan, the re-check of previously reported findings, the completion mark and the explanation step.

A change scan is the only one of the three that re-checks earlier findings and dispatches finding-explainer agents.